**Follow-up analysis in Claude's financial workflows**

Follow-up analysis means asking Claude for additional analytical perspectives based on what the first round of financial analysis found. If a segment such as cloud shows accelerating growth, the next prompt can ask whether competitors are experiencing similar trends. If margins are expanding, the user can request a comparison with peer margins to determine whether the improvement is company-specific or industry-wide. These prompts extend the Analyze phase, in which Claude interprets retrieved data, before a deliverable is created.